`client.messages.create` sends a basic extended thinking request to Claude Sonnet 5.5 in the Anthropic Python SDK, which is installed with `pip install anthropic`. The client comes from `anthropic.Anthropic()`. The `thinking` argument selects adaptive thinking, where the model decides how much to reason, and asks for a summary of that reasoning, while `output_config` sets the effort level.

```python
import anthropic

client = anthropic.Anthropic()

response = client.messages.create(
    model="claude-sonnet-5-5",
    max_tokens=16000,
    thinking={"type": "adaptive", "display": "summarized"},
    output_config={"effort": "xhigh"},
    messages=[{"role": "user", "content": "List every valid ordering of five talks under these constraints: ..."}],
)
```